**Q: As I understand it, the claude-for-manufacturing intake form tracks "the customer never said" separately from "the customer said two different things." Have I got that right?**

Yes. The intake form keeps two registers, `missing_register` and `ambiguous_register`, because the two problems call for different responses. A field that was never stated is missing, and it needs a question to the customer. A field that was stated contradictorily in two places is ambiguous, and it needs a decision. Entries in `ambiguous_register` list the `values_found`, each with its `source_ref`, while entries in `missing_register` record `should_have_come_from`. Both record `why_it_matters`. Collapsing the two into one list would lose the distinction between what needs a question and what needs a decision.